**Q: Can I point Claude Code at a particular branch of a plugin repo, or am I stuck with whatever it fetches by default?**

You can name a branch, and tags work as well. Claude Code 2.0.28, released on October 27, 2025, added branch and tag support for git-based plugins and marketplaces. It uses fragment syntax: write the repository, then a `#`, then the branch or tag you want. The form looks like this:

```
owner/repo#branch
```

Replace `owner/repo` with the real repository and `branch` with the branch or tag name. The support covers individual git-based plugins and also git-based marketplaces, which are the sources that plugins are installed from.